One piece of company research, the Competitive Landscape write-up from Task 1, feeds three charts about rivals: positioning (chart_16), market share (chart_17) and benchmarking (chart_18). Market size is handled separately, with the Market Opportunity write-up on total addressable market (TAM) supplying chart_15, Market Size Evolution. Both assignments come from Task 4, the chart generation workflow of the equity-research initiating-coverage skill in Anthropic's `anthropics/financial-services` repository.